**Getting more than 20 work items in one response**

A request that lists an environment's work items on the Claude API returns at most 20 of them when no size is given. The cap can be raised as far as 1000 or lowered to 1. The setting that controls it is the optional `limit` query parameter of List Work Items, a beta endpoint. Asking for the largest allowed number looks like this:

```
GET /v1/environments/{environment_id}/work?limit=1000
```